The other key, meaning the one that temporarily replaced a Google Cloud Storage bucket's default key, must stay enabled after you set the default back. In customer-owned storage for Enterprise Frontier Safeguards (beta) on Claude Platform, restoring the key from activation has no effect on objects written while the other key was the default. Those objects remain encrypted with the key they were written under.